**I have one query engine per document. What form does LlamaIndex's SubQuestionQueryEngine want them in?**

It takes them as tools. The Claude Cookbook SubQuestionQueryEngine recipe (March 1, 2024) wraps each engine in a `QueryEngineTool` and attaches a `ToolMetadata` holding a name and a description:

```python
from llama_index.core.tools import QueryEngineTool, ToolMetadata

QueryEngineTool(
    query_engine=lyft_engine,
    metadata=ToolMetadata(
        name="lyft_10k", description="Provides information about Lyft financials for year 2021"
    ),
)
```

In this Python example, `lyft_engine` is the query engine over Lyft's 2021 10-K filing. The recipe makes a matching `uber_10k` tool for Uber and puts both in a list called `query_engine_tools`. Those names appear in the log as labels on each sub-question.